**`search_publisher_articles` in Claude's bioRxiv connector**

`search_publisher_articles` is the tool of Claude's bioRxiv connector that filters published preprints by a specific journal or publisher. It does so with DOI prefixes, the leading part of a DOI; `10.1126`, for example, is the prefix for Science. The tool enables competitive analysis of which journals publish from the preprint pool.